A biology researcher, Amara, keeps her analysis packages in a conda environment. When she asks Claude Code to run her script, it fails on missing imports, even though Claude ran an activation command one step earlier.

Claude runs shell commands through Claude Code's Bash tool, where separate commands don't share a shell process. An environment variable exported by one command isn't available in the next, and only the working directory and the setup from her shell startup file can persist.

The fix is a matter of order: Amara should activate the conda environment in her terminal first and launch Claude Code afterward. The same instruction applies to a Python virtualenv, which should also be activated before Claude Code starts.